# Worked example: one task, three devices, and a linked computer

Priya works in a Claude Team organization that has Chat and Cowork unified on, so her chats and Cowork tasks share a single experience. She starts cleaning up a spreadsheet in Claude on the web, checks on it from her phone, and finishes in the desktop app. The unified Claude experience allows this because a task begun on the web can be picked up on desktop or mobile. She has not linked her computer so far, since local access is optional.

Next she wants Claude to work with a folder on her laptop, so she links the laptop through Claude Desktop, which lets Claude work with local folders and applications. What happens afterward depends on settings that her owner manages in Organization settings > Capabilities.

- **Computer access.** If it is off, a task that Priya runs from the web or mobile can't use the linked laptop, and neither can her scheduled tasks.
- **Require trusted devices.** If it is on, she must verify a new device, such as a replacement phone, before it can connect remotely to Claude on her laptop.
- **Computer use (beta).** This setting lets Claude use her computer through Claude Desktop. It is off by default and is rolling out gradually, so her organization may not have it yet.

One more control lies outside Claude's organization settings. If the laptop is a managed computer, the company's device management (MDM) tool can apply a device policy for Claude Desktop that turns off computer use and disables local MCP servers and desktop extensions.